Aisha, a real estate agent, keeps every recurring charge in her calendar. Her Claude Pro subscription has been billed on the 3rd of each month, and she plans to change to yearly payments on June 18. She isn't sure which date to mark for the next charge.

She should mark June 18 of the following year. Once a Claude Pro plan is switched from monthly to annual billing, the next billing date is set to one year from the date of the switch, so her old monthly date on the 3rd no longer determines it. The switch date is the day she goes to Settings > Billing, clicks "Adjust plan," selects "Get Pro annual plan," reviews the price, and clicks "Confirm subscription," because the annual period begins immediately.